# Briefing: Eight Best Practices for Claude Code Plugin Commands

**Subject:** the best practices summary that closes `plugin-features-reference.md`, a reference file of the command-development skill in the plugin-dev plugin (GitHub repository anthropics/claude-plugins-official). It addresses slash commands that are bundled in Claude Code plugins and lists eight things those commands should do.

1. **Use `${CLAUDE_PLUGIN_ROOT}` for all plugin-internal paths.** This environment variable resolves to the absolute path of the plugin directory. Scripts, templates, configuration and resources should all be reached through it.
2. **Validate inputs early.** A command should check required arguments, verify that files exist and validate the format of arguments.
3. **Document plugin structure.** Authors should explain which files are required, record what each script is for and make dependencies clear.
4. **Integrate with plugin components.** Agents are referenced for complex tasks, skills are used for specialized knowledge, and hooks, which execute automatically on events, are coordinated with when relevant.
5. **Provide helpful error messages.** A message should explain what went wrong, suggest a fix and offer alternatives.
6. **Handle edge cases.** Four are named: missing files, invalid arguments, failed script execution and missing dependencies.
7. **Keep commands focused.** Each command gets one clear purpose. Complex logic is delegated to scripts, and multi-step workflows use agents.
8. **Test across installations.** Testing means verifying that paths work everywhere, trying different arguments and validating error cases.

**How the items relate.** The first and last items concern the same paths: one says how to write them, and the other says to confirm that they work on different installations. Items two, five and six deal with bad conditions, from detecting them to reporting them. Agents appear twice, once as the component for complex tasks and once as the way to keep a multi-step workflow from crowding a single command.